A research librarian commissions an assistant that will work through a document collection for hours. The developer building it knows the conversation will keep growing and asks what happens when there is no room left for more messages.

The Claude Agent SDK handles this with its compact feature. Anthropic's September 29, 2025 article "Building agents with the Claude Agent SDK" notes that when agents run for long periods, context maintenance becomes critical. The compact feature automatically summarizes previous messages when the context limit approaches, so the agent won't run out of context. The trigger is nearing the limit, and the summarizing happens automatically. Anthropic says the feature is built on Claude Code's compact slash command. For the librarian's long job, earlier messages get condensed into a summary as the limit nears.